`connection_type` is one of two things that decide whether the Claude approval page asks the person to select an organization. The other is the set of requested scopes. In signing in with Claude (beta), a request with no `connection_type` and only the scopes `openid`, `email`, `profile`, or `offline_access` needs no organization, so the selection step is skipped. Any other request, Linked billing included, needs one of the person's Claude organizations. Separately, the app's **Who can link** setting can still limit sign-in to members of your organization.